**My custom tool call came through with `evaluated_permission` set to `ask`. I assumed custom tools have their own approval event, but I can't find one.**

There isn't a separate one. Claude Managed Agents (beta) uses `user.tool_confirmation` for custom tools just as it does for other tool calls. The difference comes afterward: a custom tool executes in your system, so after allowing the call you run it and report back with `user.custom_tool_result`. In Python, with `event` as the `agent.custom_tool_use` event and `call_tool` as your own function:

```python
client.beta.sessions.events.send(
    session.id,
    events=[
        {
            "type": "user.tool_confirmation",
            "tool_use_id": event.id,
            "result": "allow",
        },
    ],
)
client.beta.sessions.events.send(
    session.id,
    events=[
        {
            "type": "user.custom_tool_result",
            "custom_tool_use_id": event.id,
            "content": [{"type": "text", "text": call_tool(event.name, event.input)}],
        },
    ],
)
```

Note that the confirmation uses `tool_use_id`, while the result uses `custom_tool_use_id`.